An operator of an MCP tunnel on Claude Platform (research preview) may edit Helm values under `gateway.config.*`, find `/etc/mcp-gateway/config.yaml` inside a container, and then see an image, a Compose service and a Helm container all named `mcp-proxy`. These are not separate gateway and proxy components. Every one of those names points to a single thing, Anthropic's routing component in the tunnel stack, whose canonical name is the proxy.